**The easiest route to Anthropic's coding agent**

Someone who wants to start using Claude Code without running an install command in a terminal has a simple option. After downloading the desktop app and signing in with a plan, that person finds the agent already present, with nothing else to install. It lives under the tab labeled "Code" in Claude Desktop. Terminal installers for macOS, Linux and Windows also exist, but the desktop tab is the easiest path.